Starting with only a phone, a developer in India made their first applications, earned enough to buy a laptop, and today builds enterprise systems. The tool for those first phone-built applications was Agent 4, the Claude-powered AI agent from Replit, and the enterprise work takes place on the same platform. This account appears in Anthropic's customer case study of Replit.